Tide tables are what a sailing trip planner's agent needs, and fetching them from a marine data site fails with a 403. The error names that site's host as blocked. A teammate who recently fixed some refused Claude API calls by relocating them suggests doing the same here.

That advice fits a different problem. The agent runs in a `limited` cloud sandbox on Claude Managed Agents (beta, header `managed-agents-2026-04-01`). A 403 that names a blocked host is not one of the Claude API sandbox-restriction errors. For this one, the developer should check which hosts the environment's networking configuration allows.

The restriction errors read differently, for example `Access restricted by network policy. Contact IT Administrator.` Those come from the Claude API, are not fixed by adding hostnames to `allowed_hosts`, and call for moving the request out of the sandbox.